Consider a company whose requests come from one Google Cloud project while its Cloud Storage bucket sits in a second and its Cloud KMS key in a third. It has to prove that it owns all three. Its Claude Console organization also cannot be one managed through a cloud provider, and Anthropic has to approve its setting of keys and buckets. These are the conditions for configuring Enterprise Frontier Safeguards (EFS, in beta) on Agent Platform through the beta data controls API on the Claude API. The account team's setup guide gives the steps for meeting them.